`StopDetails` is the structured object that a Claude API response includes when its `StopReason` is `"refusal"`. In the Anthropic C# SDK it exposes a `Category` and an `Explanation`. The pattern `is { } details` checks that the object is present and binds it to a variable, and `Category?.Raw()` reads the raw category value.

```csharp
if (response.StopReason == "refusal" && response.StopDetails is { } details)
{
    Console.WriteLine($"Category: {details.Category?.Raw()}");
    Console.WriteLine($"Explanation: {details.Explanation}");
}
```